**Design note: an automated evaluation harness for a Claude RAG pipeline**

*Context.* We are building a retrieval augmented generation (RAG) system, in which Claude answers from retrieved documents, and we are modeling its evaluation on the Claude Cookbook RAG guide of July 2, 2024.

*Decision 1: favor volume.* A reference answer in that guide's evaluation set states that many test cases graded automatically are preferable to a few test cases with high-quality human grading. We will therefore build a large question set and grade it with a model.

*Decision 2: use a parseable verdict.* The guide's judge model sets a Generated Answer against a Correct Answer and returns a `<content>` block. Our harness will read the true or false value in `<is_correct>` for scoring and store the `<explanation>` text for later review.

*Decision 3: plan for run time.* The guide's end-to-end evaluation has 100 questions and reports accuracy while running. With Claude 3 Haiku as generator and Claude 3.5 Sonnet as judge, the recorded run took roughly 5 to 8 seconds per question and stood at 0.8000 accuracy after question 50. We will not adopt that number as a target, since absolute values differ on current models. A full run may also hit rate limits, depending on usage tier, and the full end-to-end evaluation can be skipped when tokens need conserving.

*Decision 4: choose an embedding format.* Embeddings are numeric representations of text used for retrieval. Another reference answer gives two options for an embeddings request: an unspecified format returns lists of floating-point numbers, and the value "base64" returns Base64 encodings. We will leave the format unspecified and work with the float lists.